A regulatory associate knows which category her company's new monitor falls into and knows that a similar product is already on the market. She wants to learn what each fact means for the safety part of the trial plan.

Anthropic's clinical-trial-protocol skill (anthropics/life-sciences repository) relates device class to risk status in its Section 10.6 guidance. Class III devices are usually significant risk (SR) and require a premarket approval (PMA). Class II devices can be either SR or non-significant risk (NSR), so the class alone does not settle the question. Class I devices are usually exempt unless they are SR.

For a device on the 510(k) pathway, the guidance uses the predicate device, the existing product that the new one is compared with. The protocol leverages the predicate's safety data and justifies a similar safety profile.